Suppose a command-line tool written in Go should print a limerick from Claude piece by piece. The tool fills an `anthropic.MessageNewParams` with three fields: a model such as `"claude-opus-5-6"`, a `MaxTokens` number such as 64000, and a user message wrapping a text block. Handing those params and a context to `client.Messages.NewStreaming`, from the Claude API Go SDK, yields the stream object that events are then read from.

```go
params := anthropic.MessageNewParams{
    Model:     "claude-opus-5-6",
    MaxTokens: 64000,
    Messages: []anthropic.MessageParam{
        anthropic.NewUserMessage(anthropic.NewTextBlock("Write a limerick about a cat")),
    },
}
stream := client.Messages.NewStreaming(ctx, params)
defer stream.Close()
```